Bankruptcy checks are one of the kinds of real-time registry search offered through Claude by an Australian search plugin, and three of its tools are named for that area. A name search appears as `bankruptcy_name_search`, a record extract as `bankruptcy_extract_record`, and bankruptcy context as `bankruptcy_mcp__get_bankruptcy_context`. These three make up the bankruptcy group in the tool list of InfoTrack, a plugin in the Claude marketplace.